The changelog of Anthropic's official C# SDK and its release tool, release-please, both depend on how commit messages are written. Contributors to `anthropic-sdk-csharp` label each commit with a type, for example `feat(scope):`, `fix(scope):`, `chore`, `docs` or `refactor`, and that list is not exhaustive. The format that feeds the release process and the changelog in this way is called Conventional Commits.